The no-precedent hard stop is a rule in the written-consent skill of Anthropic's claude-for-legal corporate-legal plugin. It applies only when two conditions both hold: no consents repository is configured under `## Board & Secretary` in the practice profile, and no seed consent (a sample prior consent) has been provided. A seed counts if it was uploaded in the session, or if it is referenced under Consent format with extracted resolution, recital and authorisation language. When the rule fires, Claude is told to stop before drafting, to skip Step 1 intake, and to use neither a generic template nor a filler format.